**Connection order in the Zoom plugin's RTMS bot example**

The RTMS (Real-Time Media Streams) bot example belongs to the Zoom plugin at `partner-built/zoom-plugin` in the GitHub repository anthropics/knowledge-work-plugins. After the `meeting.rtms_started` webhook has arrived, the bot proceeds in a fixed order. Step 3 opens the signaling WebSocket, Step 4 opens the media WebSocket, and Step 5 sets up keep-alive management. The example is written in JavaScript and gets its WebSocket client from the `ws` package:

```javascript
const WebSocket = require('ws');
```